More than 20 new MCP connectors and 12 new plugins made up the release that Anthropic announced for lawyers. The connectors tie Claude to software that the legal industry already depends on, and each plugin is shaped around specific legal work or a practice area. Both were introduced in the article titled "Claude for the legal industry," which also carries an update noting that ready-to-use artifacts for legal work are now part of Claude for Legal.